Anika built a formula tool for a tutoring assistant. Her logs show the first attempt at raising a number to a power erroring out, followed by a retry that works.

The Claude Cookbook "Tool evaluation" notebook (September 10, 2025) recorded this pattern in its sample report. Its Python calculator had no documentation, so `claude-sonnet-4-6` first wrote `^` for exponentiation and received an error. It then switched to Python's `**` operator:

```python
10000 * (1 + 0.05/12)**(12*3)
```

That call returned 11614.722313334678. In its feedback, the agent said the `expression` parameter should state that it uses Python syntax, especially `**` in place of `^`. Anika applies this advice by filling in the parameter description of her own tool:

```python
"expression": {
    "type": "string",
    "description": "Python syntax. Use ** for exponentiation, not ^.",
}
```